**Turning a Python function into a tool for an agent**

*I've got a function I'd like to expose as a custom tool in the Python Agent SDK. How do I mark it up?*

Use `tool()`, the SDK's decorator for defining MCP tools with type safety. You apply it to an async function, and the result is an `SdkMcpTool`. Its four parameters are:

- `name`: a unique identifier for the tool.
- `description`: human-readable text saying what the tool does.
- `input_schema`: a type or dict that defines the input parameters.
- `annotations`: optional `ToolAnnotations`, which give clients behavioral hints. Clients shouldn't rely on these hints for security decisions.

```python
from typing import Any
from claude_agent_sdk import tool


@tool("greet", "Greet a user", {"name": str})
async def greet(args: dict[str, Any]) -> dict[str, Any]:
    return {"content": [{"type": "text", "text": f"Hello, {args['name']}!"}]}
```